**Q: The ROI report prompt in the Claude Code monitoring guide is fixed to "last sprint" and that one set of metrics, so I can't really tailor it, right?**

It is meant to be tailored. The anthropics/claude-code-monitoring-guide repository offers five customization tips for its Claude Code ROI report generation prompt. Adjust the metrics JSON so that it matches your actual telemetry data, and add team-specific context in the prompt. You can request a specific time period, with "for June 1-7, 2025" given as the example wording. Additional metrics can go in too, such as error rates or deployment frequency. The last tip is to ask for comparisons with previous periods.